Destroy order matters for Workload Identity Federation resources in Anthropic's Terraform provider. As long as an unarchived rule points at an issuer or a service account, the Claude API won't archive that issuer or account, so the rule must go first. Terraform removes it first when the rule refers to the other resources instead of holding their IDs as literal strings. Write `issuer_id = anthropic_federation_issuer.github.id`, and use a reference the same way for `target.service_account.service_account_id`.